# Paths exempt from the `customHeadersHelper` header

The `customHeadersHelper` header is the extra token header that Claude Code v2.1.341 or later obtains from a script for a proxy in front of a Claude apps gateway. A proxy that enforces it still has to accept two groups of requests without it:

- Sign-in requests from the browser to `/device`, `/device/deny`, and `/oauth/callback`
- Telemetry exports to `/v1/metrics`, `/v1/logs`, and `/v1/traces`

These exemptions keep browser sign-in and telemetry functioning.